A solo developer with an individual account in the Claude Console may want to script administrative work and find that the account can't produce a key for it. The fix is to set up an organization, which the Admin API needs. Within a Claude Console organization, a role requirement applies as well: creating the key takes the admin role. Once both are in place, that admin can create a Console Admin API key.